The graded investment thesis shown in the Deal Desk interface is drawn from `agent.outcome_evaluated` events, which a grader emits, as described in the starter README of this Anthropic workshop on Claude Managed Agents. The grader works against a statement of what a finished result looks like, and Deal Desk lets users define such outcomes inline in the chat. The event that declares that definition of done for the session is named `user.define_outcome`.